**Which column should be the primary key in my verdicts table?**

*Our Python AI security server for Inference hooks (Claude Enterprise) answers allow or deny on each request Anthropic posts to it. I'm adding a table of those answers and was going to use an auto-increment ID plus a timestamp.*

Key the rows on the `webhook-id` header. The request body holds the same value as `request_id`, so read whichever is handier:

```python
# Inside a BaseHTTPRequestHandler do_POST method
record_key = self.headers.get("webhook-id")  # equals the body's request_id
```

An auto-increment ID can't tell you that two rows belong to one delivery. `webhook-id` can, because it is unique per delivery and Anthropic's connection-failure retry carries the same value. With it as the key, a retried delivery maps to the same record.